Dynamic filtering for Claude's web search tool, which filters results with code before they reach the context window, is offered on four platforms: the Claude API, Claude Platform on AWS, Claude Models on Google Cloud (Anthropic managed), and Microsoft Foundry deployments hosted on Anthropic. Claude Models on Google Cloud (Google managed) has only the basic tool, `web_search_20250305`, with no dynamic filtering. Apart from its Anthropic-hosted deployments, Microsoft Foundry is listed as supporting just that basic version too.